**Q: New to Claude Code here. I'm tired of reminding Claude to run Prettier. Can it just happen automatically?**

A hook does this: a shell command that Claude Code always runs at a given point. Use the `PostToolUse` event with an `Edit|Write` matcher so it runs only after the file-editing tools. Add this to `.claude/settings.json` in your project root:

```json
{
  "hooks": {
    "PostToolUse": [
      {
        "matcher": "Edit|Write",
        "hooks": [
          {
            "type": "command",
            "command": "f=$(jq -r '.tool_input.file_path') && npx prettier --write --ignore-unknown \"$f\""
          }
        ]
      }
    ]
  }
}
```

The command pulls the edited file's path out with the JSON tool `jq` and hands it to Prettier. Install `jq` first: `brew install jq` on macOS, or `apt-get install jq` on Debian and Ubuntu.